**Comparison: `create-pin` and `plan-pin-schedule` in MakeBox for Pinterest**

The MakeBox for Pinterest plugin, listed in the Claude marketplace, creates, publishes and schedules Pinterest Pins from Claude. It supports image, carousel and video Pins with SEO titles, descriptions and alt text, and its listing says that the user approves every Pin. Two of its components can schedule a Pin, and they differ in scale.

| | `create-pin` | `plan-pin-schedule` |
|---|---|---|
| Unit of work | One Pin (image, carousel or video) | A content calendar across days and boards |
| Main job | Writes the Pin from the user's facts and media | Plans the calendar |
| Approval | Shows the Pin for approval first | Schedules each approved Pin |
| Timing | Publishes now or schedules through MakeBox for Pinterest | Schedules with MakeBox for Pinterest |
| Queue | Not part of its description | Manages it: move, cancel, review results |

A single post that should go out today fits `create-pin`, because its description includes publishing immediately. A run of Pins over many days and several boards fits `plan-pin-schedule`, which also handles later adjustments to the queue.

A third component covers both kinds of work. `makebox-pinterest-manager` is a content manager for the user's own Pinterest accounts: it writes Pins from real facts and plans calendars, and it publishes and schedules each Pin that has been approved. Organizing boards and reading analytics are also among its duties.